An independent record label delivers cover art through a distributor's dashboard. Its TypeScript agent, using `claude-sonnet-5-6`, can click and type there but can neither attach the artwork nor run a script to check the track list.

Those abilities are `file_upload` and `javascript_exec`, members of the SDK's browser toolset (beta) that start disabled. On a driver class that implements them, they are enabled through `configs`:

```typescript
const browser = new MyBrowser(backend, {
  configs: { javascript_exec: { enabled: true }, file_upload: { enabled: true } },
  confirm: makeConfirm(),
  urlPolicy
});
```

`makeConfirm()` is the developer's factory for the required approval callable, which answers `true` to run a call or `false` to refuse it. `urlPolicy` checks the URL in each `navigate` call. Before artwork can be attached, the options also need a `filePolicy`. `javascript_exec` should stay disabled unless egress rules restrict the browser's outbound connections to the hosts the task needs.